**I'm a bench biologist who has never touched AI. Is AI Fluency for Scientists aimed at someone like me, and how much time would it take? A certificate would be nice too.**

You are in the intended audience. AI Fluency for Scientists, a Claude Academy course currently in beta, is for working scientists in the life sciences, whether bench, computational or clinical, and no AI experience is needed. It has 40 lessons and takes 3 hours. Each lesson runs 2 to 7 minutes, and most are hands-on exercises in Claude. On the credential question, note that the course offers no completion badge.